An assistant professor answers the same handful of questions dozens of times each week. She would rather spend those hours in real conversations with students and wants to know how much time an AI assistant might return.

Praxis AI's CEO, David James Clarke IV, gave a figure in Anthropic's case study. Praxis creates digital twins of professors, virtual teaching assistants built with Claude in Amazon Bedrock. Clarke said, "We've seen up to 70% time savings for faculty." He explained the mechanism this way: "By handling repetitive queries, the AI frees up professors to focus on high-value interactions with students." The 70% is the upper end of what Praxis had seen, so the professor should read it as a ceiling reported by the company's CEO.